A wedding photographer cancels a full-resolution gallery export. The studio's assistant stores every response from Claude, and the last one is a request to pause until the export is done, which the app deliberately left unanswered.

That request is a held call to the wait tool, part of async tools on the Claude Messages API: Claude calls `wait` when it has nothing to do until a result arrives. The message that ends the export early must also answer any `tool_use` block in the last stored response that has no result. For a wait call, the recommended text is `A result arrived.`

The same `user` message carries both blocks:

```json
[
  {
    "type": "tool_result",
    "tool_use_id": "toolu_02",
    "content": "A result arrived."
  },
  {
    "type": "tool_result",
    "tool_use_id": "toolu_01",
    "content": "Job 4: This tool call was stopped before it finished. Its outcome is unknown.",
    "status": "failed"
  }
]
```

Stopping the export itself is left to the app's code.